Anthropic's guide "Using LLMs to secure source code" (May 27, 2026) gives advice on how often to run its find-and-fix loop, the cycle of discovery, verification, triage and patching. On the first iteration with a codebase, a team should run the loop multiple times and decide when to stop using two inputs: the number of net-new findings and its risk tolerance for that system. After that first iteration, scanning should continue either periodically or whenever the code meaningfully changes.